Elena, a procurement lawyer, has the counterparty's draft in her downloads and the company playbook buried elsewhere. She wants Claude to read both and leave its results where she can find them, without copying text out of a chat.

A working folder in Claude Cowork does this. She puts the incoming MSA and the contract playbook in one folder on her machine, for example:

```
Contracts / Acme-MSA
  Acme-MSA-v3-counterparty.docx
  contract-playbook-2026.pdf
```

Then, in the Claude desktop app, she clicks **+ Add folder** and selects it. Claude reads the two files from that folder. When the review is done, it writes the clause table and the redlined draft back to the same folder, next to the original.